`checked` is the flag that gives a zero quantity its meaning in containment plans written by the `ncr-writeup` skill of Anthropic's Claude for Manufacturing plugin.

```
qty: 0, checked: true
qty: 0, checked: false
```

The first line means somebody looked and found no parts. The second means nobody has looked, so the location is neither clear nor contained. `installed_at_customer` is very often the second kind because the plant's records cannot answer it, and the skill says to write it that way rather than leave it out.